A mobile developer opens a pull request and finds thirty automated comments, most about variable names, with one real data leak buried near the bottom. He asks how to make the reviewer put serious issues first and quiet down on the rest.

The sample REVIEW.md in Anthropic's AI-native SDLC playbook (August 21, 2026) defines severity and limits noise. REVIEW.md is the review policy file at the repo root, and a "nit" is a minor finding:

```markdown
## What Important means here
Reserve Important for findings that would break behavior, leak data
or breach a policy. Style and naming are nits.

## Cap the nits
Report at most five nits per review; summarize the rest as a count.

## Do not report
Generated files under src/gen/ and anything CI already enforces.
```

Under this policy, his naming comments would be nits: at most five are reported, and the remainder appear as a count. Generated files and checks CI already enforces are skipped entirely.